Players of an online game write to support about crashes, purchases and dozens of other topics. The developer's single Claude API prompt has to explain crash types and purchase types side by side, and fine distinctions within each area get little room.

A hierarchical classifier helps here. Intents (ticket categories) are organized as a tree, with a classifier at every level. Its advantage is greater nuance and accuracy, because the developer can create a different prompt for each parent path. The prompt under the technical branch can concentrate on telling installation trouble from connectivity trouble, while the billing prompt covers only invoices, payments and refunds. Such targeted, context-specific classification can improve accuracy and handle customer requests with more nuance. The approach is worth considering at 20 or more categories. Because multiple classifiers can increase latency, Anthropic recommends implementing it with the fastest model, Haiku.